Automation handles most of a museum network's review of Claude in Slack, and the developer who wrote it wants a short manual checklist for whatever a person must still look at.

The automated part uses the Claude Tag API with the `read:claude_tag` scope. The API is in beta and available only to Claude Enterprise organizations. Two of its gaps are filled by checking claude.ai.

The first concerns Claude Tag Bundles, which are named sets of access such as connectors and repositories. A Bundle's targets cover channels and workspaces only, so the reviewer looks in claude.ai for Bundles attached to anything else, such as the organization's Slack defaults or a rule that covers many channels.

The second concerns the network's Slack Enterprise Grid. Grid workspaces that aren't set up are absent from the API's lists, so the reviewer checks claude.ai for those before flagging settings that break policy.